`bootstrapOidc`, the Claude Desktop on 3P key that names the OpenID Connect provider for the bootstrap sign-in, must be written as one JSON string when it is set in an MDM profile. Splitting it into separate values such as `bootstrapOidc.clientId` does not work. The failure is silent: the app uses the device-code sign-in instead. The content of the single string looks like this, with placeholder values:

```json
{"clientId":"example-client-id","issuer":"https://idp.example.com"}
```